If a script requesting Claude Code usage metrics authenticates with a workspace key, or any other key limited to one workspace, that credential won't work. The fix is to switch to a Console Admin API key, an `org:admin` access token, or an organization-scoped personal or service account key. Single-workspace keys are excluded from the Claude Code Analytics API (`/v1/organizations/usage_report/claude_code`).